# Worked example: choosing an Anthropic Ruby SDK release for a reporting dashboard

A developer is building an internal dashboard in Ruby on Anthropic's usage reports, cost reports and analytics. The app has anthropic-sdk-ruby 2.14.0 installed, and the question is how far to upgrade.

**Panel 1: cost reports with clear failure messages.** Error codes for cost report size limits were added in 2.15.0 (2026-11-30), so the installed version already falls short.

**Panel 2: a list of projects.** The analytics list of projects in the new projects experience came in 2.17.0 (2026-12-03). It was added as a beta. The only other feature in that release was the `organization_url_fetch_disabled` error code.

**Panel 3: skills shown with their plugin.** Organization skills analytics gained `plugin_id` in 2.18.0 (2026-12-07). That release also let callers filter the workspace list with `user_profile_ids`.

**Panel 4: spend by Project.** Version 2.20.0 (2026-12-10) gave the usage and cost reports two new ways to filter and group: by claude.ai Project and by Project tag. Support for Project tags in the Admin API shipped alongside them.

**Panel 5: telemetry delivery.** Beta telemetry destinations gained `delivery_health.traces` in 2.20.0. As of 2.22.0 (2026-12-16), `last_error`, `last_error_at` and `last_success_at` were read under `delivery_health.traces` instead of directly under `delivery_health`.

**Result.** All five panels need at least 2.20.0. A first release limited to panels 1 to 3 could ship on 2.18.0.